A round thousand seemed like a sensible reasoning allowance for a bird-call identification app's short field notes, so Petra entered 1000. The Claude API answered with a 400 `invalid_request_error`:

```text
thinking.enabled.budget_tokens: Input should be greater than or equal to 1024
```

Petra's app uses extended thinking, a deprecated setting for earlier models such as Claude Haiku 4.5 (`claude-haiku-4-5-20251001`), in which `budget_tokens` fixes the thinking budget. The minimum is 1,024 tokens. Anything smaller fails, and 1,024 itself is accepted, so she has no need to pad the value to 1,025. The smallest valid setting looks like this:

```json
{"thinking": {"type": "enabled", "budget_tokens": 1024}}
```

When interleaving (thinking between tool calls) isn't in effect, `max_tokens` must also be greater than the budget.